**Migration checklist: moving URL-based image prompts to Amazon Bedrock**

An application on the Claude API currently points Claude at images hosted online. Its user message begins with an `image` content block that has a URL source, and a text block with the question follows:

```python
content = [
    {"type": "image", "source": {
        "type": "url",
        "url": "https://platform.claude.com/docs/images/vision-example.jpg",
    }},
    {"type": "text", "text": "Describe this image."},
]
```

Vision, Claude's image-input feature, is stable on Amazon Bedrock and Amazon Bedrock (bedrock-runtime), but this block cannot move there unchanged. Work through these items before switching.

1. **Replace each URL source.** Both Bedrock platforms accept only base64 sources, in which the encoded image travels inside the request body. The application has to supply the image data itself.
2. **Fill in both base64 fields.** Set `media_type`, and put the encoded string in `data`. The new shape can be tried on the Claude API first with the Anthropic Python SDK, where `image_data` holds an encoded PNG:

```python
client = anthropic.Anthropic()
message = client.messages.create(
    model="claude-opus-5-6",
    max_tokens=1024,
    messages=[{"role": "user", "content": [
        {"type": "image",
         "source": {"type": "base64", "media_type": "image/png", "data": image_data}},
        {"type": "text", "text": "Describe this image."},
    ]}],
)
```

3. **Check each image's size.** The Bedrock limit is 5 MB per image, counted on the base64-encoded form.
4. **Check the whole request.** Total request size is also lower on both Bedrock platforms.
5. **Estimate conversation growth.** Multi-turn and agentic requests resend the complete history, so every earlier base64 image is sent again on each turn, and size and latency can climb significantly. Uploading images to the Files API and citing a `file_id` solves this on the Claude API, but `file_id` sources are unavailable on Bedrock.

The URL restriction applies equally to Claude Models on Google Cloud (Google managed).